"Keep it small" is the only instruction a museum's audio-guide team has given its Claude Opus 4.6 coding agent, and the pull requests are still bloated. The lead developer wants something more concrete.

Claude Opus 4.5 and Claude Opus 4.6 tend to overengineer, and Anthropic advises specific guidance to counter it. Anthropic's sample prompt opens with a general rule:

```text
Avoid over-engineering. Only make changes that are directly requested or clearly
necessary. Keep solutions simple and focused:
```

Four labeled areas follow:

- **Scope:** no features, refactoring, or "improvements" beyond what was asked.
- **Documentation:** no docstrings, comments, or type annotations on code Claude didn't change.
- **Defensive coding:** no error handling, fallbacks, or validation for scenarios that can't happen.
- **Abstractions:** no helpers, utilities, or abstractions for one-time operations.

Swapping the vague phrase for this opening plus the four rules tells Claude which kinds of extra work to leave out.